Samir's company set up his Anthropic credential profile with an in-house onboarding utility. When Claude Code reported that the profile's login had expired, he ran `/login` and picked **Sign in with your Console account**. He ended up with a new API key, while the profile was still expired.

That is the expected result. Claude Code replaces the expired credential this way for profiles written by the keyless Console sign-in or by the Claude Platform CLI's `ant auth login`. For a profile that another tool created, choosing **Sign in with your Console account** leaves the profile as it is and creates an API key.

To renew the profile, Samir signs in again with the tool that created it. If an administrator provisioned the profile's credential, he asks that administrator to issue a new one.